# Design note: estimating the cost of polished visuals on Claude Opus 5.6

**Context.** Our webpage generator calls the Claude API, and we're evaluating Claude Opus 5.6 for it. On visual tasks such as artifacts, webpages, and 3D scenes, Claude Opus 5.6 keeps its work simple unless asked for more. We want richer illustrations and need to know what they'll cost.

**Proposed change.** Add this line to the `user` message that requests the work:

```text
Make visuals look better.
```

In Anthropic's testing on Claude Opus 5.6, the line improved most visuals, especially illustrations and graphics. It also used about 15–40 percent more output tokens, and requests took considerably longer.

**Inputs to the estimate.** Turning that token increase into a dollar range requires the model's prices. Anthropic publishes prices, limits, and model IDs for this model on the Claude Opus 5.6 overview page (platform.claude.com/docs/en/models/opus-5-6/overview). We'll take the price from there, check our longer outputs against the listed limits, and copy the model ID from the same page.

**Comparison with today's behavior.** Production currently runs Claude Opus 5.5. That is the model that Anthropic's "What's new in Claude Opus 5.6" page uses as its point of comparison, so the changes it lists describe our exact step. We'll read it to decide what else to test.

**Steps.**

1. Measure output tokens on Claude Opus 5.6 for a sample of page requests without the added line.
2. Rerun the sample with the line, recording tokens and request time.
3. Price both runs with the overview page's figures.
4. Leave the rest of our Claude Opus 5.5 prompts unchanged unless testing shows a behavior that the Claude Opus 5.6 prompting guide describes.